A report to Anthropic about a Claude API request should carry that request's ID, a string that looks like `req_018EeWyXxfu5pfWkrYcMdjWG`. The API delivers it in the `request-id` response header. With the Anthropic TypeScript SDK, most methods spare you from reading the header yourself, because the value is copied onto the object they return. After `const message = await client.messages.create(params)`, where `params` holds the request parameters, the ID is available as `message._request_id`.